**Q: Once I approve Claude using my connected tools in Claude Meetings, it never asks again, right?**

That is only partly right. In Claude Meetings, Claude uses a person's connected tools only with that person's permission. It asks the first time, and a yes applies going forward. Spoken requests are the exception: for now, as Anthropic put it in the November 12, 2026 announcement, when someone asks out loud, Claude asks each time to confirm who is speaking. Someone who has already approved tool use should still expect that check whenever they make a request by voice. Permission is also per person, so your yes covers your own connected tools and a teammate grants permission for theirs.